**Q: If I connect our project tracker, `/process-doc` can create follow-up tasks as well as write the document, correct?**

Correct. In Anthropic's Operations plugin, the `/process-doc` skill has instructions that apply when a project tracker connector is connected, which it denotes with the placeholder `~~project tracker`. Under that condition the skill tells Claude to create tasks for process improvement action items. It also tells Claude to link the process to related projects and workflows. Both actions are additions to the command's main output, a complete standard operating procedure (SOP), and both are listed only for the case where the tracker is connected. The skill points to CONNECTORS.md for checking which tools are connected.